**Q: RED from triage-nda. Can we sign?**

No. The routing for RED in the `triage-nda` skill, part of Anthropic's legal plugin in the knowledge-work-plugins repository, reads: "Full legal review required. Do not sign." RED is the classification for NDAs with significant issues, such as an embedded non-compete or a hidden IP assignment. The skill names three ways forward for such an agreement. The organization can negotiate it, send a counterproposal using the organization's standard form NDA, or reject it.